**32 operations, 21 paths, 8 tags**

Thirty-two endpoint operations, 21 path templates and 8 tags: these are the coverage figures that the Zoom plugin's Whiteboard reference reports. Twelve of the operations fall under the Project tag, five under Document and four under Collaborator. Archiving and Export hold three each, File and Import hold two each, and Settings holds a single operation. All of them are reached under `https://api.zoom.us/v2`, the base URL that the reference gives for the Zoom Whiteboard API.